**So this is odd. I signed in with `ant`, ran a role change against the Admin API, and it complains as if I'd used an API key. I never passed one! Is the CLI ignoring my login?**

Check your environment for `ANTHROPIC_API_KEY`. When an access token and that variable are both set, the SDK and the `ant` CLI send the key. Changing a member's role is a sensitive action in a Claude Console organization, and by default no API key can perform one, so the response is a 403 with `api_key_sensitive_actions_disabled` in `error.details.error_code`.

Clear the variable and retry:

```bash
unset ANTHROPIC_API_KEY
```

With the key gone, the request goes out with your access token, which needs the `org:admin` scope.